Picture a developer who wants an agent on `claude-opus-5-6` to use the built-in toolset of Claude Managed Agents (beta `managed-agents-2026-04-01`) yet have no `bash` tool. Since that tool is part of the toolset, the developer keeps the `agent_toolset_20260401` entry in `tools` and disables the tool by name. The entry's `configs` array, which holds settings for individual tools, receives this object in the `POST /v1/agents` body:

```json
{ "name": "bash", "enabled": false }
```